**My Claude Cowork task is scheduled, so I can shut my laptop and it'll still read my local folder, right?**

Not if the task relies on a folder stored on that computer. For a scheduled task in Claude Cowork to use a folder on your machine, the computer has to be on and awake, and the Claude desktop app has to be open, so that Claude can reach the files. Take a task set for every Monday at 7am that checks a local Infra/cloud-cost folder for a new billing export: leave the computer running, awake, and with the desktop app open at that time.